**How should I spread effort levels across a pipeline built entirely on Claude Opus 5? Some steps are trivial, one is a brutal multi-file code change.**

Claude Opus 5 supports `low`, `medium`, `high`, `xhigh` and `max` through `output_config.effort`. Begin at `high`, the default, and let your evals move each step.

For the trivial steps, use `low` and `medium` freely wherever quality holds up in testing. They are your primary control for token cost and response time on this model. The hard code change is a candidate for `xhigh`, which fits demanding coding and agentic work. Keep `max` for a task that justifies unconstrained token spending. At `xhigh` or `max`, set a large `max_tokens`, with 64k as a reasonable start.